**Q: Our ERP's name covers several products and I don't know which we run. Surely Claude can work it out from the login URL, and then we'd know how to connect?**

Neither half holds in the Claude for Manufacturing `custom-connector` skill. Where a system name is ambiguous, the skill tells Claude to ask the system's administrator for the product, version and hosting, and never to infer them from a login URL. Having those answers doesn't settle the connection method either. Version and hosting narrow the search, but they do not by themselves prove that any rung of the access ladder works, whether that rung is a vendor MCP, an API wrapper, a database view or something lower.